`anthropic.BetaToolRunnerParams` is the second argument of `client.Beta.Messages.NewToolRunnerStreaming`, the constructor for the beta streaming tool runner in the Claude API Go SDK. That runner builds each streamed message and runs its tool calls. The struct's `BetaMessageNewParams` field receives the request params, and `MaxIterations` is set alongside it, to 5 in the example. The first argument of the constructor is the tool list, a `[]anthropic.BetaTool`.

```go
// tools: []anthropic.BetaTool
// params: BetaMessageNewParams
runner := client.Beta.Messages.NewToolRunnerStreaming(tools, anthropic.BetaToolRunnerParams{BetaMessageNewParams: params, MaxIterations: 5})
```